**Tool permissions in the Microsoft 365 connector**

Tool permissions controls which individual tools Claude can use within the Microsoft 365 connector, so you can turn off specific ones while leaving the rest active. To change a tool:

1. Click "Microsoft 365."
2. Toggle the tool on or off under Tool permissions.

One possible setup keeps document search on and turns email access off, which leaves Claude able to look through your files while it can't use your email.